The Zoom plugin's WebSocket connection guide, part of Anthropic's knowledge-work-plugins repository, states its authentication rule in one sentence: "WebSocket connections require a valid Server-to-Server OAuth access token." Server-to-Server is abbreviated S2S in the guide. The token is generated before the socket is opened, and it is then passed as the `access_token` parameter in the Zoom WebSocket URL.